**Q: I added an env var to the `launch` target in the riv2025-long-horizon-coding-agent-demo's Makefile. `make update-runtime-env` just merges changes, so it'll survive, right?**

It won't. The demo's CLAUDE.md warns that the Makefile target `update-runtime-env` replaces all environment variables. A variable added to `launch` but not to `update-runtime-env` gets wiped on the next update, so it has to be added to both targets.

The project ran into this itself. According to CLAUDE.md, it was the root cause of issues #5 to #13, in which `CLAUDE_CODE_USE_BEDROCK` went missing. The repository, anthropics/riv2025-long-horizon-coding-agent-demo, was built for AWS re:Invent 2025 and is now archived, so no fixes will be made to it.